The file `MAINTAINERS.md` on the main branch of the GitHub repository `modelcontextprotocol/modelcontextprotocol` names the people who can merge changes in the areas of the Model Context Protocol (MCP) project that they own. The same people take part in discussions of the roadmap and priorities. They can also act as sponsors for a Specification Enhancement Proposal (SEP), a new Member or a new peer. These privileges belong to the Maintainer role.